**New to running Claude Code self-hosted runners. Where do sessions get their Claude config from, and why didn't my edits show up?**

The runner captures a directory into a snapshot at startup and seeds it into each session's `CLAUDE_CONFIG_DIR`. That directory is `~/.claude` by default, and the environment-only setting `SELF_HOSTED_RUNNER_HOST_CONFIG_DIR` changes it. Edits on disk take effect only after you restart the runner.

Watch for one side effect: setting the variable also moves where the runner reads `.claude.json` for MCP seeding. That lookup relocates even if you set the variable to its own default, `~/.claude`. To turn seeding off entirely, point the variable at an empty directory. Self-hosted environments are in public beta on Team and Enterprise plans.